**No server-side storage of advice after the response**

Nothing remains stored on the server after the response, and the guidance written by the consulted model travels back inside the API response itself. This is how data is handled under the zero data retention eligibility of the advisor tool, Claude Platform's beta feature for letting an executor model consult an advisor model mid-generation. Covered Models, which have their own 30-day retention requirement unless an organization qualifies otherwise, are subject to restrictions.